`messages` can make a Claude API on-demand compaction request (beta `compact-2026-09-04`) fail with a 400 in three ways before any summary is written. With no `user` or `assistant` content, the code is `compaction_nothing_to_summarize`; send at least one such message. With a last `assistant` turn whose tool call has no result yet, send that turn's tool results and then compact. On a model with preserved thinking, a message that a thinking block is `bound to a different conversation` means the block failed the prefix check; handle that error in code, then compact.